**A revoked token, a CA still in place**

The setup token is dead, yet any certificate authority (CA) it registered on the Claude Enterprise MCP tunnel is still there. Revocation leaves earlier additions untouched, and that gap is the reason a second task follows it. The engineer prints each install's CA fingerprint, and an Owner matches the results against what the tunnel's page in claude.ai shows. A forward proxy's CA is not expected to turn up in this match. The list to use on the page is labeled **Certificates**.